**`thread` when a call spans a `compaction` block**

`thread` should be left off a Claude Messages API conversation in which an async tool call is still running at a `compaction` block. The block comes from compaction at a token threshold, the `compact_20260112` edit, which works with async tools. If a call hasn't ended at the point where that block appears, send the conversation without `thread` rather than continuing it on a message thread.